Say a team wants its Claude-powered support assistant to resolve more questions, but its eval only counts whether each reply includes a link to a help article. The team presumes that links and resolutions go together, and nothing in the eval tests that. Tuning against this score moves link frequency, which may or may not move resolutions. `/claude-api hillclimb` guards against this trap by making sure that the eval measures the intended outcome, not just a behavior assumed to correlate with it.